A user may ask how to set up @Claude, or how its configuration inherits across a workspace and its channels. Another may want to add a GitHub repo or a connection, understand how agents, agent scopes and profiles work, or learn the best practice for read versus write access. All of those questions are listed triggers for the `config-guide` skill in the claude-tag-troubleshoot plugin.